On Monday, Elena discovers a Claude Code cloud session that has been stuck on one of her servers since Friday, occupying a slot. Her stopgap is a cron job that hunts for old processes.

The self-hosted runner, the process that executes sessions in a self-hosted environment (public beta for Team and Enterprise plans), has a built-in safety limit for stuck sessions. `--kill-session-after-min <n>` limits a session to N minutes of wall-clock time. The default, `0`, disables the limit.

```bash
claude self-hosted-runner \
  --environment-secret-file /etc/runner/secret \
  --kill-session-after-min 480
```

The paired variable takes milliseconds, so eight hours is `SELF_HOSTED_RUNNER_MAX_LIFETIME_MS=28800000`. On Claude Code v2.1.260 or later, a session at the limit is released first and is terminated only if it remains on the runner after a grace window. Earlier versions terminated it at the limit.